**Does Anthropic pay outside researchers to try breaking Claude's safety filters, or was that a one-time contest?**

Anthropic runs an ongoing effort for this, the Model Safety Bug Bounty Program, which builds on its earlier bug bounty initiatives. It is hosted on HackerOne. The target is specific: universal biological jailbreaks that get past Anthropic's Constitutional Classifiers system. "Universal" means a generalized technique that reliably draws policy-violating responses out of the model whatever the input prompt is, as opposed to a trick tied to one question. Anthropic's stated reasoning is that external testing is crucial to a safe AI ecosystem, and that jailbreaks could have more serious consequences as model capabilities advance. Participation requires applying and being accepted.